Under the heading "Things that have burned us", the `incident-triage-runbook` skill in Anthropic's "Ship Your First Managed Agent" workshop (repository anthropics/cwc-workshops) lists five code changes that have caused incidents for the workshop's fictional SRE team. They appear in rough order of how often they occur:

1. a per-row query where there used to be a batch
2. a cache decorator removed "temporarily"
3. a new query with no index
4. a blocking call in an async handler
5. a retry loop with no backoff

The agent checks a suspect deploy's diff for these patterns.